The pay-transparency check in the hiring-review skill of Anthropic's employment-legal plugin (anthropics/claude-for-legal) asks two questions in sequence. First, does the employee's jurisdiction require a salary range in the job posting? Second, if it does, is the offer within the range that was posted? The skill does not store the answer. It tells Claude to research the current rule, including any recent amendments or new enforcement guidance.